**Q: Does a customer keep zero data retention if we move them over to EFS? We marked them before we'd accepted the EFS terms.**

No. Moving a customer who was marked under only the zero data retention (ZDR) terms to Enterprise Frontier Safeguards (EFS) ends that customer's ZDR. Because of that, two steps come before any change to the customer:

1. Finish setting up your organization, including the EFS terms.
2. Have your Anthropic account team confirm that you can mark this customer for EFS, and wait for the answer.

Leave the customer's requests and existing mark as they are until the confirmation arrives. The steps that follow it, which change the requests' retention or pause them and replace the mark, are the ones that end ZDR.